The text editor tool lets Claude read a file before answering a question about it. In an example from the Claude Academy course "Building with the Claude API", Claude has the tool and receives the prompt "Open the ./main.py file and summarize its contents". Claude uses the tool to view the file, reads the contents, and then provides a summary. The view request is carried out by the developer's implementation, since only the tool's schema is built into Claude.